Allowed values is the setting that decides where a Claude Enterprise project tag gets its codes. An Owner picks one of two options while creating the tag: "Predefined values only" has users choose from the Owner's list, and "Any value" lets them enter their own. With predefined values, the list goes under Values, either one value per line or as a single-column CSV file with `value` as the header. To extend the list later, open the tag on the Tags page and click "Add values" or "Import CSV."